**Q: What data does invoice-chase get from NetSuite, QuickBooks, Xero, PayPal and Stripe?**

The reference file for the invoice-chase skill in Anthropic's Small Business plugin describes each of these accounts-receivable (AR) sources as follows:

- NetSuite provides AR aging through reports and SuiteQL.
- QuickBooks provides an AR aging report with invoice dates, due dates and days outstanding.
- Xero provides aged receivables by contact through `get_aged_receivables`, with invoice detail.
- PayPal supplies invoices and settlement timing.
- Stripe supplies overdue invoices and failed subscription charges.

Stripe carries one extra instruction: the skill tells Claude to pull it whenever it is connected.